# Four inbox replies about EFS on Amazon Bedrock and Google Cloud

Enterprise Frontier Safeguards (EFS) is Anthropic's beta Zero Data Retention (ZDR) offering, in which encrypted Sealed Safety Data goes to a bucket that the customer owns. These replies concern the two cloud platforms.

**"We call Claude through Amazon Bedrock. Do we use the Console's Programs page?"**
That page is the Claude Platform route. Bedrock customers get EFS through AWS, and customers of Claude Models on Google Cloud (Google managed) get it through their Anthropic account team. If the goal is to offer EFS to your own customers, that starts from a different path than access for your own use.

**"Our Bedrock bucket shows no data from Claude Opus 5.6."**
This can happen. On Amazon Bedrock, EFS might not write Claude Opus 5.6 data to your bucket. Eligible Bedrock customers can qualify for ZDR on that model with no bucket at all.

**"We have a bucket on Google Cloud. Is Claude Opus 5.6 under ZDR?"**
Do not assume so from the bucket. On Claude Models on Google Cloud (Google managed), EFS might not write Claude Opus 5.6 data there, and eligible customers can qualify for ZDR on the model without a bucket. Ask your Anthropic account team to confirm ZDR for Claude Opus 5.6 before relying on it.

**"Does a Business Associate Agreement matter on these platforms?"**
It does. With a Business Associate Agreement (BAA) with Anthropic, EFS is not currently available on Amazon Bedrock or on Claude Models on Google Cloud (Google managed).